**Q: I'm fairly new to this. To move a Zoom cloud recording into S3, I have to save the file to my server's disk first and then upload it, don't I?**

You don't have to. The Recording & Transcription guide in the partner-built Zoom plugin for Claude (anthropics/knowledge-work-plugins) streams the recording directly from Zoom to Amazon S3. It requests `file.download_url` with axios, sending a Bearer token and setting `responseType: 'stream'`. The resulting `response.data` goes to `uploadToS3`, the guide's helper that uses the stream as the `Body` of the S3 upload.

```javascript
async function archiveToS3(file, meetingUuid) {
  const response = await axios({
    method: 'GET',
    url: file.download_url,
    headers: { 'Authorization': `Bearer ${accessToken}` },
    responseType: 'stream'
  });
  
  const key = `recordings/${meetingUuid}/${file.file_type.toLowerCase()}.${file.file_extension}`;
  return await uploadToS3(response.data, key);
}
```